Suppose a social media manager attaches a presenter photo and two product pictures, then writes a prompt that says only that a woman holds a shoe. Nothing in the text says which picture is the person and which are the product.

One item in the QuickDesign skill's pre-generation checklist, from the anthropics/claude-plugins-community repository, has Claude confirm that every attached reference image is named in the prompt by its `@ImageN` label. The labels follow submission order: the first `--reference-image` is `@Image1`, the second is `@Image2`, and so on, for both nano-banana-2 image edits and Seedance 2.0 R2V video generation.

The skill's reasoning is that attaching several images does not by itself tell the model how to use them. An explicit prompt does, as in the skill's example:

```
"@Image1 holds @Image2 / @Image3 in her right hand."
```

With three images attached, all three labels should appear.